**Q: Our inventors hate getting vague rejections. If the invention-intake skill declines a disclosure, can it just write "not patentable" and stop there?**

No. The invention-intake skill, in the ip-legal plugin of Anthropic's claude-for-legal repository, requires every DECLINE verdict to be backed by a concrete reason that the inventor can understand. It rules out "Not patentable" as a decline reason. Its example of an acceptable one is: "barred by your paper at NeurIPS 2023 — the US one-year bar ran in December 2024." That wording names the specific disclosure that barred the invention and says when the US one-year bar, the grace period after a public disclosure, ran out.